**Whose job is it to shrink browser screenshots?**

Your application's. Captures returned through a toolset are not downscaled by the Claude API, and one that is too large gets the request rejected with `invalid_request_error`. Two ceilings matter: the image size limits of the model you use, and a tighter per-image limit for requests with more than 20 images. For the browser use tool (`browser_toolset_20260801`), that count includes the `screenshot` and `zoom` images already in the conversation.